The `/debug` skill of the Engineering plugin in Anthropic's knowledge-work-plugins repository lists in its description the situations meant to trigger it. One is an error message or stack trace. Another is a phrase such as "this works in staging but not prod" or "something broke after the deploy". The last is the more general case in which behavior diverges from what is expected and the cause isn't obvious.